**Q: I'm new to writing proposals. What is Claude supposed to pull out of a customer call transcript?**

The proposal-builder skill in Anthropic's Small Business plugin gives Claude five targets:

- **Direct quotes about what the customer wants**, reused in the proposal because customers recognize their own phrasing and it signals they were heard.
- **Constraints mentioned in passing.** "We can only get in after 6" drives cost but never appears in a scope list.
- **Who actually decides.** "I'll need to run it by the board" changes the timeline and the follow-up.
- **Budget signals**, meaning anything said about money, such as "Last time we paid around 8".
- **Complaints about the last vendor**, which the proposal should quietly address.